**Q: Dividing up work before launch: who owns security for the files Claude keeps in memory, us or Anthropic?**

Your team does. The Claude API memory tool (`memory_20250818`) is client-side: Claude only requests file operations, and your application runs every one of them against storage you control. The safeguards are therefore your responsibility.

Path validation is mandatory. A malicious path such as `/memories/../../secrets.env` can reach files outside `/memories`, so your handler must validate every path in every command. In Python, `pathlib.Path.resolve()` and `relative_to()` help confirm that a path stays inside the memory directory.

Assign owners for the other safeguards too: stripping sensitive data before a write, capping how large a file can grow, and periodically deleting memory files that haven't been accessed in a long time.